Whether a compromise case applies is the deciding test when a leak doesn't match the named categories. Picture a research preview MCP tunnel in Claude Enterprise marked "Use connect tokens for this tunnel" or showing a **Beta token**, where the exposed item is not that token, a Tunnels API key, an Owner's account, a host, or a cluster. A yes sends you to the compromised MCP tunnel procedure, and a no sends you to the ordinary leaked token response. This branch is labeled "If anything else could be exposed."